**Comparison: a single MCP connector and a plugin bundle for Claude**

Third-party developers extend Claude mainly through plugins, which can contain MCP connectors, Agent Skills, or the two together. Anthropic's directory submission portal, announced on September 25, 2026, accepts a plugin for the Claude directory in either of two forms.

| | Single MCP connector | Plugin bundle |
|---|---|---|
| What it consists of | One MCP connector | MCP servers combined with skills |
| What the developer supplies | A pointer to a remote MCP server | A repo hosted on GitHub |

The forms differ in how much they carry. A developer taking the connector path identifies a remote MCP server. One taking the bundle path puts servers and skills together on GitHub and submits that repository.

Claude Code widens what a plugin may hold. Beyond MCP servers and skills, a plugin in Claude Code can also include four other kinds of component: LSPs, commands, hooks, and agents.

Plugins do not replace their parts. Anthropic said in its September 25, 2026 announcement that skills and MCP connectors would stay as building blocks and that the Claude directory would continue to list them. It also described a bridge between listing types: in the future, a developer with a connector listing would be able to turn that listing into a plugin. Anthropic presented the conversion as a future capability when it made the announcement.